**Worked example: roll-forwards and balance in a 3-statement model**

The figures below are invented for illustration. The checks come from the 3-statement-model skill in Anthropic's anthropics/financial-services repository, which directs Claude's review of a populated Excel model.

**A supporting schedule.** A roll-forward carries a balance from the start of a period to its end. The skill requires the logic to be complete:

```
Beginning + Additions - Deductions = Ending
```

Suppose a debt schedule opens at 200, adds 50 and deducts 30, so that it ends at 220. The opening 200 must equal the prior period's closing balance. The schedule's total must tie to the matching line item on the main statement, so Balance Sheet debt should read 220. Any assumption used in the schedule's calculations must match the Assumptions tab.

**Retained earnings (RE).** The Balance Sheet check is:

```
Prior RE + Net Income - Dividends +/- Adjustments = Ending RE
```

With prior RE of 300, Net Income of 80, dividends of 20 and no adjustments, ending RE should be 360.

**The Balance Sheet as a whole.** The skill's primary check is Assets = Liabilities + Equity for every period. Liabilities of 400 and equity of 600 require assets of 1,000, and the same test is repeated for each period in the model. Three further checks follow. If the Cash Flow Statement shows ending cash of 150, Balance Sheet cash must also be 150. Working capital accounts tie to their supporting schedules if applicable, just as debt ties to a debt schedule if applicable. Signs must be appropriate, meaning that assets are positive and most liabilities are positive.